Guessing model names has become a habit on the team behind a sailing-log summarizer. They keep a loop that tries several plausible spellings until the Claude API stops saying "not found".

The loop is unnecessary. A wrong model ID produces a 404 `not_found_error`, and the fix is to send a name that the API accepts. Two kinds work: an exact model ID taken from the models documentation, or an alias, another accepted name for a model, such as `claude-opus-5-6`.

```json
{"model": "claude-opus-5-6"}
```

The team can replace the guessing code with one such value in configuration. A correct ID or alias can still return 404 when the model is not available to their organization, and that response looks identical to the one for a nonexistent model. `GET /v1/models` lists the models that the organization can use.